Customers must each submit their own application, for either EFS or Legacy zero data retention (Legacy ZDR), when a company's Claude-based product lets them prompt the model for open-ended responses, unless Anthropic permits the company to check eligibility itself. Such a product is a promptable offering, and it falls outside the company's own application for the beta Enterprise Frontier Safeguards (EFS) program.